**Q: If the MCP `initialize` handshake goes away, where do the protocol version and client capabilities go?**

They travel with each request. SEP-2575 ("Make MCP Stateless," created 2025-06-18, Final) takes several values that the Model Context Protocol handshake used to negotiate and places them in per-request `_meta` fields under the `io.modelcontextprotocol/` namespace. The values it lists are `protocolVersion`, `clientInfo`, `roots`, `logLevel` and `clientCapabilities`. Client identity, for example, uses this key:

```
io.modelcontextprotocol/clientInfo
```

The approach relies on the specification's allowance for "purpose-specific metadata" reserved by definitions in the schema. Some details changed after the SEP was finalized: PR #3002 made `io.modelcontextprotocol/clientInfo` optional, though clients SHOULD still include it on every request unless specifically configured not to. The current MCP specification is authoritative.